# Support desk briefing: Claude Desktop v19.39161.1 and v19.39161.4 compared

Two Claude Desktop releases came out on consecutive days in December 2026. This briefing sorts several of their changes by version.

## v19.39161.1 (2026-12-17)

- **Lost Code sessions.** The page listing all Code sessions gained "Find missing sessions", which restores sessions on the same computer that had vanished from the list.
- **Old servers.** Connections from commands in chats and tasks were deprecated for servers that support only the original Diffie-Hellman (DH) or a DSA key. They could stop as early as January 4, 2027. So could `git` over SSH with AWS CodeCommit and Azure DevOps, where `https://` URLs are the replacement.
- **SSH hosts.** Hosts needed Claude Code 2.1.352 and the SSH helper version beginning with b1ed95ffed62.

## v19.39161.4 (2026-12-18)

- **Network drives on Windows.** In tasks on the user's computer, a request to use a folder on a mapped network drive began producing a request to allow that folder, once per task. Users had previously chosen the folder in a picker.
- **Session windows.** A window opened with File > New Window got a session-switching sidebar and a split view of its own, plus a name and color of the user's choice. These additions did not reach third-party deployments in this version.
- **SSH hosts.** The requirement rose to Claude Code 2.1.353, with an unchanged helper. Version 19.39161.7 (2026-12-21) raised it again to 2.1.354, still with that helper.

## When an SSH session does not start

Ask whether the organization installs Claude Code on its SSH hosts itself or serves it from its own mirror. Such administrators had to add the matching version before computers updated, or sessions on those hosts might not start.